Wanting students to see what the assistant is doing, the developer of a flash-card generator copies a summary setting from another project into her request. Her app runs Claude Sonnet 5.5 with no up-front thinking, and the calls now come back with a 400 error.

The mode she uses is `between_tools`, and it accepts nothing in `thinking` except `type`. Adding `display` (`display_` in Ruby, `Display` in C# and Go), or any other field, triggers the error. The valid setting is:

```text
thinking: {"type": "between_tools"}
```

Nothing is lost by dropping `display`. Under `between_tools`, progress-update `thinking` blocks, which hold the longer notes Claude Sonnet 5.5 writes between tool calls, already carry their summaries, so the app only has to render each one that has text. The mode also needs `high` effort or below; at `xhigh` or `max` it returns a 400 error too.